**The launcher setting is deployed, but nothing changed**

Owen rolled out his company's launcher for Claude Code this morning. A developer who had background tasks going since yesterday starts another one, and it still doesn't go through the launcher. The setting itself is correct.

Claude Code background agents run under a supervisor, a per-user process that outlives the shell. A supervisor that is already running keeps the launch configuration it started with, so a newly deployed `processWrapper` setting, which prefixes the supervisor and its workers with a corporate launcher, doesn't affect it. Closing the terminal isn't enough.

After the launcher setting is deployed, the developer runs:

```bash
claude daemon stop --any
```

The next `claude agents` or `--bg` then starts a new supervisor that honors the launcher. Owen adds the command to his rollout steps, directly after the settings change.